`schema_enforcement_failed` marks a rare result on Claude Sonnet 5.6: a response under structured outputs or strict tool use that doesn't match its schema can stop with this reason. Throw the response away and retry, with a limit on the number of attempts. On Amazon Bedrock, an error is returned in place of the stop reason. The value is new to migrating code, because starting models such as Claude Sonnet 5.5, Claude Sonnet 4.6 and Claude Haiku 4.5 don't return it.